**Q: `healthz` vs. `readyz` on the self-hosted Claude Managed Agents server: which do I use for what?**

They serve separate purposes on a Kubernetes install. `/cma-server/healthz` is how you check the TLS load balancer or ingress from outside the cluster:

```bash
curl -s https://<host>/cma-server/healthz
```

The expected response is `{"status":"ok"}`.

`/cma-server/readyz` is for routing. Traffic must go only to servers that are ready, so a load balancer that reaches the server pods directly has to probe that path on each pod and skip any pod that returns `503`. If your load balancer sends traffic through the `cma-server` Service, you don't need to add that probe, because the Service already sends requests only to ready servers.